**From 60 to 90 seconds for a Claude in Chrome call**

Ninety seconds, up from sixty, was the new allowance that the October 5, 2026 release of Claude Code (version 2.1.290) set before a certain Claude in Chrome call counts as timed out. A call needing 75 seconds would have been reported as a timeout under the old limit but fit within the new one. The call that received the extra 30 seconds was `browser_batch`.